**Two ways for an MCP server to ask the user something**

Priya maintains a server that connects an assistant to her company's shipping service. Midway through a task it sometimes needs a contact name, and at other times it needs the user's API key. She wonders whether one kind of prompt covers both.

In the Model Context Protocol (MCP) specification, version 2026-07-28, a server asks the user for more information through the client with an `elicitation/create` request. Its parameters come in two kinds. `ElicitRequestFormParams`, with mode `"form"`, collects non-sensitive information through a form in the client, which suits the contact name. `ElicitRequestURLParams`, with mode `"url"`, gathers information by way of a URL that the user navigates to. The specification's example of sensitive data, an API key, uses this second kind. Priya therefore sends a form-mode request for the name and a URL-mode request for the key.